**Q: Who picks the scopes, me or Anthropic? And if none are sent, do I just grant my default? (Claude Managed Agents, first time doing this.)**

You pick them. As the operator of the authorization server that accepts workload authorization grants (JWTs identifying an agent in Claude Managed Agents; beta, by request), you tell each customer which scopes to request, for example `tickets:read`. On every token request, check that the calling agent is allowed the scopes in the `scope` parameter.

That parameter might be missing, and your default scope then takes its place in the same check: confirm that the caller is allowed the default before issuing a token. A failed check gets a standard OAuth error such as `invalid_scope`.